**How to narrow an `owner/*` grant in a Claude Tag Bundle**

An `owner/*` entry in a Claude Tag Bundle, such as `acme-labs/*`, covers every repository that Claude's GitHub App reaches in that GitHub organization, including ones it reaches later. To take one repository away from Claude in Slack, the wildcard has to be swapped for the repositories that should stay. The steps use the Bundle repositories endpoints of the Claude Tag API, a beta that only Claude Enterprise organizations can call.

1. **Check whether your organization has restricted changes.** Naming individual repositories in place of a wildcard counts as adding them, and organizations with restricted changes can't add repositories. Storing data outside the US puts an organization in that group. If that describes yours, this swap is unavailable.
2. **Check the Bundle.** Some Bundles can't be changed by the API. Edit those in claude.ai.
3. **Read the current lists**, so that the update keeps entries that were added recently.
4. **Send the full write access list** without the wildcard. In Python, with a key that has `write:claude_tag`:

```python
client = anthropic.Anthropic()

result = client.beta.organization.claude_tag.bundles.repositories.update(
    "capp_011CZkZjLP1cWxj5EtMmdgbq",
    repositories=["acme-labs/tools", "acme-labs/site", "acme/api"],
)
```

Each repository that you name must be in a connected GitHub organization, where the GitHub App reaches it. After the swap, the list no longer picks up `acme-labs` repositories that the GitHub App reaches later. Another Bundle may also still grant access to the repository that you dropped, so check for that before removing it.